A router that picks any available account for each turn needs a constraint before it serves Claude Opus 5.6. Later turns of a Messages API conversation should go through only two kinds of account: the one that started the conversation, or one linked to it. Multi-account teams add this constraint when they migrate from Claude Sonnet 5 or from Claude Opus 4.1, 4.5, 4.6, 4.7, 4.8, 5, or 5.5, so that every conversation remains with its original or a linked account.